Anyone looking for a clinical trial protocol template in Anthropic's GitHub repository anthropics/healthcare will find one in Markdown under the name `FDA-Clinical-Protocol-Template.md`. Its full path is `plugins/healthcare/skills/clinical-trial-protocol/assets/FDA-Clinical-Protocol-Template.md`. As the path shows, the file sits in the `assets` folder of a Claude Code skill that belongs to the repository's healthcare plugin, and that skill is named clinical-trial-protocol.